A price-monitoring agent was given permission to reach `example.com`, yet its requests to `www.example.com` are blocked. The developer assumed that naming the main domain would cover everything beneath it.

Host matching in Claude Managed Agents is stricter than that. In an environment with `limited` networking, which denies traffic by default, `allowed_hosts` lists the hosts that may be reached. A bare hostname matches only that exact host, so `example.com` does not match `www.example.com`. A wildcard entry works the other way: `*.example.com` matches every subdomain of `example.com`, but not `example.com` itself.

Covering both the main domain and all of its subdomains takes two entries:

```json
{
  "networking": {
    "type": "limited",
    "allowed_hosts": ["example.com", "*.example.com"]
  }
}
```

If the agent needs only the `www` host, listing `www.example.com` by itself opens that one host and nothing broader.